A catering company owner is starting a new round of prospecting in the spring and cannot remember why she quit writing to certain event planners last autumn. One of them may have asked to be left alone.

The outreach-composer skill in Anthropic's Small Business plugin guards against this with a short instruction: "Record every stop reason." A stop reason is the cause for ending a message sequence, and the skill lists four: the person replied, the person asked to be removed, the email hard-bounced, or four touches brought no engagement.

The skill gives two grounds for keeping the record. The next run needs to know why outreach ended, and contacting someone the owner already burned is worse than not contacting them at all. With reasons recorded, the caterer could tell a permanent removal request from a contact who simply never answered.